When a person must approve a tool call before it runs, when tool activity needs custom logging, or when a tool should execute only under certain conditions, the right choice on Claude Platform is to handle Claude's tool calls and results in application code. This approach is the manual tool-use loop. It is the recommended alternative in these cases to the beta SDK tool runner, the helper that otherwise automates the loop.